`anthropic/maxResultSizeChars` is an annotation that an MCP tool can set to declare its own result size limit in Claude Code. For text content, a tool with the annotation uses that value no matter what the `MAX_MCP_OUTPUT_TOKENS` environment variable says. The variable applies to tools that declare no limit. Image data is the exception: a tool returning images stays subject to `MAX_MCP_OUTPUT_TOKENS`.